**Decision guide: does the Dynatrace plugin for Claude Code fit your task?**

These questions compare a task with what the Claude marketplace listing says the Dynatrace plugin offers.

**Do you have a Dynatrace environment and work in Claude Code?** The plugin's purpose is to connect those two. The data it works with is pulled from that environment directly into the session.

**Is your task one of the three it names?** The listing mentions investigating production issues, reviewing deployments, and checking for vulnerabilities. If a service is misbehaving in production, the first applies. If you want to look over a release, the second does. A security check for vulnerabilities falls under the third.

**Do you want an answer about your own system?** According to the listing, you can ask in plain language and receive answers grounded in what is actually happening in your environment. It contrasts these answers with mere summaries of documentation.

**Does the work match a skill area?** The plugin's Dynatrace observability skills address DQL query patterns, monitoring of applications and infrastructure, log analysis, problem investigation, and incident response workflows. Someone analyzing logs, monitoring infrastructure or responding to an incident is working within these areas, and so is someone who needs patterns for DQL queries.

A task that matches one of the three named jobs or one of the five skill areas is within the plugin's stated scope.